`anthropic-java-vertex` version 3.27.0 sits alongside `anthropic-java` 3.27.0, both in group `com.anthropic`, when a Java app uses Claude Models on Google Cloud (Google managed). They can be declared in Gradle or Maven. The Go SDK follows a similar two-part pattern, with a `/vertex` package fetched in addition to the main one.

```kotlin
implementation("com.anthropic:anthropic-java:3.27.0")
implementation("com.anthropic:anthropic-java-vertex:3.27.0")
```

```bash
go get github.com/anthropics/anthropic-sdk-go/v2
go get github.com/anthropics/anthropic-sdk-go/v2/vertex
```